**Q: Test runner won't register after updating Claude Code. We use an internal root CA. Related?**

It may well be. Claude Code v2.1.347 checks company root certificates more strictly. If your self-hosted test runner can't register after the update, get the company root certificate reissued and replace the old copy with the new one.

This is one of the problems the test step exists to catch: before moving Claude Code self-hosted runners to v2.1.345 or later, you update one runner in a test environment and make any changes your setup needs before touching the rest of the fleet. Sort out the certificate on that runner first, then confirm that a session can commit, push, and resume. Self-hosted environments are in public beta on Team and Enterprise plans.